Claude 3.5 Sonnet became the only model to consistently achieve 100% success on Block's benchmark tests, according to Anthropic's Block case study. After rigorous benchmarking, Block found that Claude had consistently outperformed other models to date in codename goose, its open source AI agent. Bradley Axen, Block's Principal Data and Machine Learning Engineer, put it this way: "For the tasks we care about measuring specifically, the Claude family has performed the best."